**Annotated script: from a Slack channel to a Claude Tag API ID**

Setting up a channel in the Claude Tag API (beta, Claude Enterprise organizations only) takes two calls with the Python SDK. Claude Tag is Claude answering mentions in Slack as a teammate.

```python
import anthropic

client = anthropic.Anthropic()

# (1)
workspaces = client.beta.organization.claude_tag.slack_workspaces.list()
for workspace in workspaces:
    print(f"{workspace.id}: {workspace.slack.workspace_id}")

# (2)
channel = client.beta.organization.claude_tag.slack_channels.create(
    slack={"workspace_id": "T01ABCD2EFG", "channel_id": "C05HJKL6MNP"},
    settings={"instructions": "Summarize decisions as bullet points."},
)

# (3)
print(channel.id)
```

**(1)** The loop walks every connected workspace and requests further pages when it needs them. Each printed line has two identifiers. The left one, such as `slws_011CZkZnWa7xPc3uJfZe5LgT`, belongs to the API. The right one, such as `T01ABCD2EFG`, is Slack's, and it is the value to copy.

**(2)** Both values under `slack` are Slack's own IDs. The workspace ID comes from step 1, and the channel ID comes from the channel's details in Slack. Any settings travel in the same request. Check before running it: when the channel has already been set up, the settings sent here replace the stored ones, and settings left out of the request keep their values.

**(3)** The call returns the channel object. Its `id` looks like `slch_011CZkZmRt4vNq8sHbYw2KdX`. Save it, because later changes to the channel's Claude Tag settings take this ID in place of Slack's.

After the script finishes, the channel has an API ID and stored instructions. Claude has not been added to the channel in Slack, since setup doesn't do that.